Before adding a contact database to his team's setup, a sales operations manager wants to know how much data it covers and which kinds of work it is meant for. His team does outbound selling, and the recruiting group down the hall might use it too.

The Claude marketplace listing for RocketReach gives both answers. According to that listing, RocketReach searches 700M+ professional profiles and 60M companies. It names five uses: sales prospecting, lead generation, recruiting, enrichment and research. Enrichment here means adding details to a list that already exists. The outbound team falls under prospecting and lead generation, and the recruiters have their own named use, so one connector would cover both groups. The figures are the listing's own claims, and he would note them that way in his evaluation.